"We're on Enterprise, so outside add-ons are already being checked, right?" A newsroom operations manager put this to her administrator after hearing that Claude could look for harmful content in them. She also wanted to know which places the check reached.

Being on an Enterprise plan did not mean it was running. As Anthropic announced in the Claude changelog on August 6, 2026, skill and plugin security scanning was in beta and off by default. This feature automatically checks third-party skills and plugins for malicious content when someone uploads or edits them, but at that announcement an organization that had left the default in place was not getting the scans.

On coverage, the announcement named three places: Claude, Claude Cowork, and Enterprise plugin marketplaces. The administrator's next step was to confirm whether scanning had been turned on for the newsroom.